**What is Anthropic's webinar "From Claude Code to an AI-native SDLC" actually about?**

"From Claude Code to an AI-native SDLC" is an on-demand webinar in which Anthropic's Applied AI team shares the path it follows with enterprise engineering organizations. SDLC stands for software development lifecycle. The path starts at an organization's first use of Claude Code and ends with an AI-native process that runs in the organization's own environment, under its own controls. The featured speakers are Louis Claxton, Forward Deployed Engineer at Anthropic, and Reshmi Krishna, Applied AI Leader at Anthropic.